"Where does the model actually run, and where do the old conversations end up?" A solutions architect at a publishing house is drawing a system diagram for the company's new desktop assistant and has several unlabeled boxes.

For Claude Desktop on AWS, Google Cloud, or Microsoft Foundry, Anthropic gave the answers on June 22, 2026. Inference, the step where the model processes a request, runs on the customer's cloud in the regions the customer configures. Conversation history is stored locally.

Two more arrows on her diagram are under the customer's control. The organization controls the endpoints that data connectors reach, and it controls the aggregated telemetry that Anthropic receives. She can therefore label the regions, the connector endpoints, and the telemetry as choices her company makes.